**How to build the REST API + webhooks pattern for Zoom**

These steps follow Pattern 1 of "Retrieve Meeting Details and Subscribe to Events", a guide in the partner-built Zoom plugin for Claude. The pattern uses server-side webhooks, which are events that Zoom sends over HTTP to an endpoint on your backend. It calls for the skills `zoom-rest-api` → `webhooks` and suits account-level event monitoring and backend processing.

**Check the fit.** The guide recommends this pattern for handling meeting lifecycle events on the backend, tracking attendance, running post-meeting workflows, automating recording downloads, and standard event-driven architectures.

**Set up once, in the Zoom Marketplace portal.** Configure Event Subscriptions there:

- Subscribe to events such as `meeting.started` and `meeting.ended`.
- Provide the URL of your webhook endpoint.
- Obtain the webhook secret token.

**At runtime, do three things.**

1. Call `GET /meetings/{meetingId}`, the step covered by `zoom-rest-api`. The response gives details such as the topic, `join_url` and host.
2. Store the meeting ID, so that the backend remembers which meetings it is tracking.
3. Receive events at the webhook handler, which is `POST /webhooks/zoom` in the guide's flow and is covered by the `webhooks` skill. Zoom sends events for all meetings, so filter them by meeting ID, then process the started, ended and participant events that remain.